# Worked Example: Checking Telegram Channel Status in Claude Code

Suppose a Claude Code user has installed the Telegram plugin from Anthropic's claude-plugins-official repository and asks, "who can reach me?" That question is one of the triggers named in the description of the plugin's user-invocable `configure` skill, alongside pasting a bot token, asking to configure Telegram, asking how to set it up and wanting to check channel status. The skill, which saves the token and reviews access policy, runs here without arguments:

```
/telegram:configure
```

**First run.** The state directory contains `.env` with `TELEGRAM_BOT_TOKEN` set, but no `access.json`, the file that holds the access policy. The skill counts a missing file as "not configured" and not as an error, so the defaults stand: `dmPolicy: "pairing"` and an empty allowlist. Following the skill, Claude reports:

1. The token is set, shown only as its first 10 characters, masked as `123456789:...`.
2. The direct-message (DM) policy is `pairing`, explained in one line.
3. The count of allowed senders is zero, and the count of pending pairings is given, with codes if any exist.

The report ends with a concrete next step. Since the allowlist is empty, the user is told to DM the bot and capture their own ID first.

**Second run.** Now the user is the one allowed sender. The skill has Claude show the allowlist and ask whether that is everyone who should reach the user through the bot. A yes, with the policy still at `pairing`, leads Claude to proactively offer `/telegram:access policy allowlist` so that nobody else can trigger pairing codes. A no means the missing people DM the bot and get paired before the lockdown.